Tasklet, the Claude-based business automation product from the team behind the Shortwave email client, was written from scratch starting in June 2025. Its first paying customers arrived by July 2025, and the team had launched Tasklet publicly by October 2025, according to Anthropic's case study on the company.